**Can I auto-approve confirmation requests from built-in and MCP tools?**

*My loop handles custom tools fine, but some of my agent's built-in and MCP tools ask for confirmation. The quick fix seems to be approving everything. Any downside?*

Those calls do need an answer from your client. In Claude Managed Agents (beta), add a branch to your event loop for `agent.tool_use` (built-in tools) and `agent.mcp_tool_use` (MCP tools), and answer each event whose `evaluated_permission` is `ask`. A branch for `agent.custom_tool_use` doesn't cover them.

Blanket approval removes the check you configured. A handler that allows every such call makes the `always_ask` permission policy behave like `always_allow`. Have the branch make an actual decision for each call, allowing or denying it.